**New here. The archive call gave me back something called a `FederationRule`. What is that thing, in plain terms?**

A `FederationRule` in the Claude API is an authorization rule that binds an external OIDC identity, an identity issued outside Anthropic, to Anthropic. It does two jobs during a token exchange. First it evaluates its match conditions, held in the rule's `match` object. Then it mints an OAuth access token for the resolved target, described by the rule's `target` object, such as a service account. The Archive Federation Rule endpoint returns this object so you can see the rule you archived; token exchange through that rule has stopped from then on.